A business student is writing a paper on how cryptocurrency companies plan to serve very different kinds of customers at large scale. She needs a statement from someone who works on the problem, saying what role an AI model is expected to play.

Anthropic's customer support solutions page carries one from Varsha Mahadevan, a Senior Engineering Manager: "We think Claude will help Coinbase build solutions for different customer segments and bring a billion customers to the crypto economy." The student should keep the tense and the hedge when she cites it. "We think" and "will help" make it an expectation about the future, and the figure of a billion customers is an aim that Mahadevan expects Claude to help Coinbase reach. The two hopes named are building for different customer segments and growing the number of people in the crypto economy.